**Our setup has just one system connected. Does estate-and-tax-brief skip the subagents and the reads it has no tools for?**

Mostly it doesn't. The estate-and-tax-brief skill in Anthropic's Claude for Financial Advisors plugin has Claude dispatch the CRM, estate-plan and tax reads to `claude-for-financial-advisors:source-extract` subagents whether or not tools were found for their systems. Where none were found, that part of the brief is written from the read's `NOT CONNECTED` return. A Step 4 custodian, portfolio or alts platform differs: it gets a read only where its tools were found. Dispatch holds with a single connected system too. Speed is the lesser reason; the greater is that every read comes back the same way, as an uninterpreted block from one system with a status that means one thing.